Wrapper scripts on a self-hosted runner face new requirements from Claude Code 2.1.341. For sessions with very long tool lists, the wrapper has to start that version or a newer one and pass these on:

```
--session-args-file
--sdk-url
CLAUDE_CONFIG_DIR
```

A wrapper around `git` has to permit new session-start commands, among them `symbolic-ref`, `for-each-ref`, `version` and fetches into `refs/worktree/`. The release also gave the orchestrator a `/readyz` page and added the runner option `--health-host 127.0.0.1`.